**Postmortem: a reminder sentence that broke a Claude research agent**

*Summary.* An agent on the Claude Messages API, using `claude-opus-5-6` with the `web_search` server tool and a client tool named `run_command` (run by our code), began to fail with a 400 `invalid_request_error`. Resumable Messages (beta) were not enabled.

*Trigger.* A change appended the text block "Keep the answer short" after the tool results in each follow-up user message. The failures came from mixed responses, in which Claude had called both tools in parallel and the search was still waiting to run. Content after the `tool_result` blocks ends Claude's turn while the server tool is pending, so the API refused the request. The error included ``was found without a corresponding `web_search_tool_result` block``. Other server tools put different names in that message, and programmatic tool calling reports `only tool_result blocks are allowed`.

*Failed first fix.* We moved the text ahead of the results. The 400 changed to `` `tool_use` ids were found without `tool_result` blocks immediately after ``. That wording first suggested a missing `tool_result`, which is one of its two causes. Content placed before the results is the other.

*Resolution.* The follow-up now keeps the earlier messages, adds the response's `content` unchanged as an `assistant` message, and ends with results only:

```json
{
  "role": "user",
  "content": [
    {
      "type": "tool_result",
      "tool_use_id": "toolu_01PjgRJLbXrXEMZwDNYLnBqk",
      "content": "Linux demo-host 6.8.0-52-generic x86_64 GNU/Linux"
    }
  ]
}
```

Each client `tool_use` block gets one `tool_result`, and the waiting search gets none.

*Where the reminder went.* The agent holds extra input until a response's `stop_reason` is neither `tool_use` nor `pause_turn`, and then adds it as a new user message in the same `messages` list.